**Q: Is there some setting or request that gets zero data retention for Claude for Excel?**

No. Claude for Excel is not currently eligible for zero data retention (ZDR), so the product doesn't support it. ZDR is the arrangement under which Anthropic does not store customer prompts and responses at rest after the API response is returned, except where needed to comply with law or combat misuse.

Eligibility differs by product and feature, so one product's status says nothing about another's. The Messages API (`/v1/messages`) is ZDR eligible, for example, and Claude Code is eligible under two separate offerings, while Claude for Excel is not eligible at present.